**`idle`, `running`, `rescheduling` and `terminated`**

`idle`, `running`, `rescheduling` and `terminated` are the four statuses of a session in Claude Managed Agents (beta). With `idle`, the agent is waiting for input. With `running`, it is actively executing. `rescheduling` reports that a transient error occurred and that a retry is happening automatically. `terminated` reports that the session has ended.